**Q: I installed the cwc-makers plugin, so the m5-onboard scripts should be sitting inside the plugin folder and I can run them from there, yes?**

No. The m5-onboard skill ships in the cwc-makers plugin for reference, but its executable scripts and the `buddy/` app bundle are kept elsewhere. They live in a local clone of https://github.com/moremas/build-with-claude, and the plugin's `/maker-setup` command creates that clone.

The working directory matters too. Every `scripts/*.py` invocation has to be run from inside the clone's `onboard/` directory, so that the argument `--apps buddy` resolves to the sibling `buddy/device/` payload. From `onboard/`, the default command for a fresh Cardputer-Adv is:

```
python3 scripts/onboard.py --apps buddy
```